A browser-testing agent on Claude Opus 5.5 prunes old steps client-side, and its team won't adopt the `compact-2026-09-04` beta yet. One engineer proposes deleting the reasoning from the steps that remain, and another proposes letting the API discard it.

The two proposals have the same effect. Preserved thinking on the Claude API verifies a `thinking` block only if the conversation before it is unchanged, so without that beta the retained turns' blocks cannot verify. The team can send `drop_block` (the `prefix_mismatch_behavior` mode that drops such blocks, as opposed to `"error"`) from the compaction onward. Or it can strip the retained turns' thinking itself, provided the strip is deterministic and recorded.

For a tool-heavy agent, one rule matters most: never strip thinking in the middle of a tool round. Whichever route is chosen, measure the effect of losing that reasoning and record the decision.